A machine learning lead has to pick one AI model for a large text-sorting job and justify the choice to his chief executive. He would like to see how another company made the same decision.

Aura Intelligence, which classifies job titles for workforce analytics, settled the question by testing. Anthropic's case study says Aura evaluated multiple AI models and selected Claude in Amazon Bedrock for its superior accuracy and contextual understanding. Setareh Lotfi, technical leader at Aura, described the comparison: "We ran four different models across competitors, and with Claude we had close to 94% accuracy." Contextual understanding counted because Aura's earlier manual approach couldn't capture how a title's meaning shifts between industries.